A small bakery's owner has a nightly Node script that draws a sales chart and writes it to `image.png` on the shop laptop. She wants Claude to comment on the chart, but the file has no web address to point to.

For a file on disk, the Claude API accepts base64, a text encoding of the file's bytes. In TypeScript, read the file with `fs`, encode it, and place the string in an image block whose source is `base64`, with `media_type` naming the format.

```typescript
import fs from "fs";

const imageData = fs.readFileSync("image.png").toString("base64");

const response = await client.messages.create({
  model: "claude-opus-5-6",
  max_tokens: 16000,
  messages: [
    {
      role: "user",
      content: [
        {
          type: "image",
          source: { type: "base64", media_type: "image/png", data: imageData },
        },
        { type: "text", text: "Which day sold the most?" },
      ],
    },
  ],
});
```